**Q: We haven't hooked up a tracker, a calendar or anything else yet. I believe /sprint-planning in the product-management plugin still works without them. Correct?**

Correct. The `/sprint-planning` skill in Anthropic's product-management plugin (anthropics/knowledge-work-plugins on GitHub) has a standalone mode, labeled "always works", that needs no connected tools. In that mode it does five things. It defines sprint goals and success criteria. It estimates team capacity, accounting for PTO (paid time off) and meetings. It scopes and prioritizes backlog items, identifies dependencies and risks, and generates a sprint plan document. Without a tracker, you supply the backlog yourself by pasting it in or describing it.